**Architecture decision record: model for a spreadsheet-and-slides reporting agent**

*Context.* Our agent turns spreadsheets into slide decks through the Claude API and currently runs on Claude Fable 5.1 (`claude-fable-5-1`). We adopted it because it improved on Claude Fable 5 in knowledge work with documents, spreadsheets and slides, at the same tier and per-token price. Its other gains over Claude Fable 5 were in long-running agentic coding, multistep research, vision, long-context retrieval and computer use.

*What the agent relies on.* Claude Fable 5.1 introduced per-message `effort`, turn-scoped `clear_at` system messages, progress updates through `thinking.display: "updates"`, and content provenance. We use the first and third. The model has no Priority Tier.

*Known weakness.* The agent rewrites earlier turns to shorten its history. On Claude Fable 5.1, edited history might or might not draw a 400, and the scope of enforcement is decided model by model. A planned Vertex deployment would use a project with no prior Claude usage. On Vertex and Bedrock, accounts and projects that first used Claude there on or after August 31, 2026 get the 400; older ones might or might not.

*Decision.*
1. The existing agent stays on `claude-fable-5-1`, now the previous Fable but still selectable by id, while we remove the history rewriting.
2. New agents do not start on it, as `claude-fable-5-2` is preferred for new Fable work.
3. New agents do not start on a Fable model by reflex either. Most workloads should begin on Claude Opus 5.6. Claude Fable 5.2, Anthropic's most capable model open to all customers and built for demanding reasoning and long-horizon agentic work, is the step to take when evals at higher effort still miss the bar.